**If `SKILL.md` just points to another file for the hard part, will Claude go and read it, or must I paste everything into one file?**

You can keep the files separate, because Claude follows the reference when the task needs it. This holds with models that support Agent Skills, such as `claude-opus-4-8`. Suppose that a user attaches `/mnt/uploads/order_form.pdf` and writes "Fill out this PDF based on what you know about me". Claude makes two Bash tool calls in sequence:

```bash
cat /mnt/skills/pdf/SKILL.md
cat /mnt/skills/pdf/forms.md
```

The first call triggers the PDF Skill, and its tool result contains the text of `SKILL.md`. That file refers to `forms.md`, so Claude decides to read it too, and a second tool result returns its contents.